Numbers in a pharmacy-shelf label translator don't match. The stopwatch around the whole Claude call reports one long duration, while the timer attached to the client reports two shorter ones.

```python
import time
from typing import Any

from anthropic import Anthropic, APIRequest, APIResponse, CallNext


def timing_middleware(request: APIRequest, call_next: CallNext) -> APIResponse[Any]:
    start = time.perf_counter()
    response = call_next(request)
    print(time.perf_counter() - start)
    return response


client = Anthropic(middleware=[timing_middleware])
```

Both readings are correct. The timer is middleware, code that the Anthropic SDK (here in Python) runs around a request, and it runs on each attempt to send that request. When the SDK retries automatically, the retry passes through every middleware again, so a timer or logger records once per attempt. The calling code sees a single result, handed back only after the last attempt. To measure the call as the app experiences it, keep the stopwatch around the API call.